**Keeping Claude Code's commands off the host machine**

A team may want two things from Claude Code at once: every engineer working in the same environment, and Claude's commands kept away from each person's own machine. Both come from putting Claude Code inside a container that the whole team shares as a definition. Command execution then takes place in the container, while the project files that get edited are still the ones in the local repository. An environment of this kind, identical and isolated for each engineer, is called a development container, or dev container.